**Q: Quick check: the Claude for Financial Advisors rebalance memo has a sign-off block at the end, and the second approver is conditional?**

Right on both counts. The Rebalance Rationale Memo in Anthropic's Claude for Financial Advisors plugin ends with an approval table giving role, name and date:

```
| Role | Name | Date |
|---|---|---|
| Advisor | | |
| [Reviewer / CCO if required] | | |
```

The advisor has a row of their own. The second row is for a reviewer or CCO (chief compliance officer) and applies only if required. After the table comes a closing note on retention: "Retain per firm books-and-records policy (Rule 204-2)."